A moulding technician looked at her chart, saw no point outside the upper or lower line, and concluded the process had been stable. A colleague asks whether that is the whole test. According to the SPC (statistical process control) drift check in the root-cause-capa skill of Anthropic's Claude for Manufacturing plugin, it is not. The check plots the measured characteristic across the run and the runs preceding it, against computed control limits. It then applies the standard run rules rather than only checking for out-of-limit points: a run of consecutive points on one side of the centre, a sustained trend, and points beyond two sigma. The skill tells Claude to say which rule triggered. The reason is that SPC exists to catch a process that is fully in spec and clearly heading out, which no individual inspection would flag.